A short proof may rest on a lemma that fails in general, and small 2×2 counterexamples are a way to find out. If such a counterexample breaks the general form, the next job is to identify the special feature of this specific instance. "Short proof → extract the general lemma" is how Anthropic's math-olympiad skill, found in the GitHub repository anthropics/claude-plugins-official, states this instruction to Claude.